Picture a team with one service in a Kubernetes pod, a second on a VM and a third on a physical server, all of which need Anthropic access tokens for the Claude API. One mechanism serves all three, provided each host runs the agent of Idira Secure Workload Access (SWA). Every service presents its SWA-issued JWT-SVID, the short-lived token that holds its SPIFFE identity, and gets an access token in return. This exchange is called Workload Identity Federation (WIF).